**Guardrails for an agentic coding tool**

Guardrails and clear success criteria are what test-driven development (TDD) provides to an agentic coding tool such as Claude Code, in Anthropic's view. The need comes from a pattern among new users, who often assign huge tasks with no boundaries and see poor output, because the tools are enthusiastic yet sometimes short of context. Anthropic's guide on scaling agentic coding calls this pattern the "do everything" trap and offers TDD as the way out.